A lab manager at a biotech startup holds the Owner role on the company's Claude Enterprise plan. A chemist has packaged a compound-screening workflow as a skill, which is a saved pipeline that colleagues can run on their own data, and the manager wants every colleague to get it. She isn't sure what to check on the admin side before asking the chemist to do anything.

On Team and Enterprise plans, the first step belongs to the Owner. She opens **Organization settings > Policy** and checks that **Publishing** is set to **Open** or **Requires review**. Either value works for giving a member's skill or plugin to the whole organization. With **Requires review**, she will later approve the chemist's request in **Organization settings > Requests**. If her settings show a single **Plugins & skills** page, she makes the same check on its **Policy** tab.